# Worked example: correcting a three-card slide under Anthropic's pptx skill

This example applies the rules of the pptx skill from Anthropic's anthropics/skills repository, which guides Claude's PowerPoint work, to a hypothetical slide with three statistic cards. The rendered image shows four defects.

**Defect 1: each card has a thin colored stripe on its left edge.** The skill tells Claude never to add such stripes, and the same ban covers full-width header or footer bars, vertical sidebar stripes and single-side borders on rectangles. It says they read as AI-generated filler. The stripes are removed and each card receives a subtle background tint. A drop shadow or an icon would also be acceptable.

**Defect 2: an icon shape does not line up with the text below it.** Text boxes have padding, which moves the text edge away from the box edge. One fix is to set this option on the text box:

```js
margin: 0
```

The other fix is to offset the shape to account for the padding.

**Defect 3: the spacing is irregular.** One gap between cards is 0.2", another is 0.5", and the right margin is 0.4". The skill calls for margins of at least 0.5" and for 0.3-0.5" between blocks, with either 0.3" or 0.5" chosen and used consistently. Both gaps become 0.3" and the margin becomes 0.5". Remaining empty space is left as breathing room.

**Defect 4: "26" sits on one line and "M" on the next.** The visual QA checklist lists a figure separated from its unit as a defect, along with text boxes so narrow that they wrap excessively. The box is widened.

The slide is then checked for other listed defects, including overlaps, citations or footers colliding with content, misaligned columns, low contrast and leftover placeholders, and it is compared with other slides of its type.